**Laying out a collapsible "reasoning" panel for each agent step**

*Front-end dev here. Our backend runs a Claude API tool loop on `claude-opus-5-6` with adaptive thinking. Should I reserve a reasoning panel for every step, and does it go above or below the tool call?*

Render the panel conditionally, and place it on top. With adaptive thinking in a tool loop, `claude-opus-5-6` can leave out the thinking block when the next step is obvious, so some responses have no reasoning to show. When a response does include a thinking block, it comes first.

On the backend, select blocks by type, so that a step without thinking yields an empty list in Python:

```python
reasoning = [
    block.thinking
    for block in response.content
    if block.type == "thinking" and block.thinking
]
```

Request `"display": "summarized"` in `thinking` so that those blocks contain text.